Project memory in Claude Desktop on Claude for Government is a set of short notes, such as preferences and decisions, that a project carries between sessions. Chat, the mode for simple conversations, has access to it: a Chat conversation inside a project can read that project's memory. The project itself is stored on the user's own device, in the Claude Desktop application data directory.